Hannah's user profile has encryption keys assigned in the US, the EU and Singapore. She needs to set a different US key, drop the EU key, and leave Singapore alone, preferably in one request.

The Claude API's beta endpoint Update Google-Managed Data Controls covers all three cases through `external_key_ids`. This optional map sits inside a `cmek` (customer-managed encryption key) object of type `enabled`, and its keys are region codes. She posts this to `/v1/user_profiles/{user_profile_id}/providers/google/data_controls`:

```json
{
  "cmek": {
    "type": "enabled",
    "external_key_ids": {
      "us": "ekey_01SDCCSbTxrXDpWc1phhtcfK",
      "eu": null
    }
  }
}
```

The External Key ID, which starts with `ekey_`, becomes the key for `us`. The `null` value removes the key for `eu`. Since `sg` does not appear, its key remains. One limit applies: as long as the control is on, at least one region must keep a key.